**Choosing Quick, Standard or Deep for an organization's code reviews**

An organization's Owners can pick among Quick, Standard and Deep for Code Review, and Standard applies by default. The organization-wide choice does not have to hold everywhere, since an Owner can assign a single repository a level of its own. The changelog for Claude Code 2.1.304 recorded this feature under the name review levels.